**The `mods/` folder and the marketplace**

The `mods/` folder of the anthropics/claude-code repository holds the code of seven mods, which are Claude Code plugins whose behaviour lives in a hooks module: `sec-default`, `diff`, `telemetry`, `agents-md`, `privacy`, `hipaa-default` and `easel`. None of them is listed in that repository's marketplace. They ship inside Claude Code, and the folder's README says that "the copies that matter are the ones already in your Claude Code."